A whiteboard at a board game rules assistant shows a queue, timestamps, and sorting logic, all meant to replay "restricted" and "no longer restricted" notifications in the right sequence.

None of it is needed. User profile events from organization webhooks (beta on the Claude API, header `webhooks-2026-10-07`) might arrive late or out of order, so the handler should act on the profile's current state. On either event, retrieve the profile with `GET /v1/user_profiles/{id}` using `data.id`, then store what `enforcement_status` and `enforcement_actions` show.

Retrieving right away is safe: Anthropic sends an event only after the profile shows the change, so the response reflects that change or a later one. After `user_profile.enforcement_action_resolved`, the resolved action has already left `enforcement_actions`. An "opened" event can even lead to an `unrestricted` profile if the action has since ended. Delivery of these events isn't live, and Anthropic doesn't send them.